**Can a Claude API request using server tools keep searching forever? I assumed it always runs until Claude has a final answer.**

It can't run indefinitely. Server tools such as `web_search` and `code_execution` run in a loop on Anthropic's side, and that loop has an iteration limit. When Claude is still working at the moment the cap is reached, the response carries `stop_reason: "pause_turn"` where a finished turn would carry `"end_turn"`. Read `"pause_turn"` as a signal that the work isn't complete, so don't present that response to your user as the final result. Code that assumes every server-tool response is finished will mishandle these cases. To let Claude carry on, re-send the conversation with the paused response included.